**`uv run mcp_client.py`**

`uv run mcp_client.py` runs the MCP client file directly in the Python project of the Claude Academy course "Claude with Amazon Bedrock". A simple test harness at the bottom of that file connects to the project's MCP server and prints the available tools. The output shows the tool definitions, including their names, descriptions and input schemas.

```bash
uv run mcp_client.py
```